**When should I distrust the settings that the Claude Tag API returns for a Slack channel?**

Distrust them when the channel is shared across workspaces in a Slack Enterprise Grid. The Claude Tag API, a beta for Claude Enterprise organizations only, combines channel, workspace and Slack default values when you read a channel with `include_inherited` set to `true`. Slack defaults are the organization-wide values set in claude.ai. In a channel that several Grid workspaces share, Claude might use only those Slack defaults, whatever the response says. A response can show a `model` whose source type is `slack_channel`, and Claude might still apply only the defaults there. In an audit, list shared Grid channels separately and note that the returned settings can differ from Claude's real behavior.